An infrastructure manager has a shortlist of AI development tools ready for sign-off, but nobody has written down how the company's teams actually reach Claude. Anthropic's article "The path to an AI-native SDLC" (December 17, 2026) would have him settle that before he chooses anything.

It gives two tasks. One is to find out whether teams use Claude directly or through a cloud provider. The other is to identify what must stay in the organization's network. The reason for the order is that some features depend on the provider, so a tool picked first may turn out to rely on something a team's route to Claude doesn't offer. The manager's next move is to ask each team which route it uses, record what has to remain in the network, and only then return to the shortlist.